Signing JSON Web Tokens (JWTs) calls for the private SDK Secret, which is used server-side only. Filling in the CDN URL and the JWT `app_key` claim calls for the SDK Key, the one public credential in the set. Optional REST API authentication relies on a private pair, the API Key and API Secret. Together these make up the four credentials issued for the Zoom Cobrowse SDK, as described in the cobrowse guide of the Zoom plugin for Claude.